While streaming a long tool call, Hana watched the input begin to arrive, yet the final message's `content` had no such block. Her code uses `client.beta.messages.stream()` in the Anthropic Python SDK with `resumption` enabled and the `resumption-2026-10-08` beta.

Under those settings a response can stop in the middle of a block, to be resumed later. The `content_block_stop` event for the block that was cut off has `event.incomplete` set to `True`, and `event.content_block` is an `incomplete_*` block, such as `incomplete_tool_use`. The message stores that block in `incomplete_content`, not in `content`.

```python
async for event in stream:
    if event.type == "content_block_stop":
        if event.incomplete:
            print("cut off:", event.content_block)
```

Hana should check the flag before treating a block as finished, and look in `incomplete_content` for the one that seemed to vanish.